**`DELETE /v1/organizations/spend_limits/{spend_limit_id}` in the Claude Enterprise Admin API**

This endpoint removes a per-user spend limit override, after which the member falls back to the inherited limit from their seat tier, group, or organization default. It needs the `write:spend_limits` scope and returns:

```json
{ "type": "spend_limit_deleted", "id": "spl_01RsTuVwXyZaBcDeFgHiJk" }
```

The ID must belong to a per-user override. Passing a seat-tier, group, or organization row returns 400 "Only per-user spend limits can be deleted via this endpoint." The API is in public beta for Enterprise organizations with usage credits enabled.